**Connecting tools for announcements, scheduling and candidate messages**

For team announcements and coordinating candidates, the tool to connect is a chat service such as Slack or Teams. Scheduling interviews and handling the onboarding calendar call for a calendar such as Google Calendar or Microsoft 365. Offer letters and communications with candidates are enabled by an email tool such as Gmail or Microsoft 365. These are the Chat, Calendar and Email categories of MCP integration that the README of Anthropic's HR Plugin (`human-resources`) describes.